**The Connection page as a home for Claude Code managed settings**

The **Connection** page of the Enterprise Admin Console holds the provider, region, project or resource, base URL, and custom request headers. An admin who moves Claude Code managed settings into the console checks that the page has each of these values. The page also has the **Model list**, which takes the place of the `availableModels` setting. The model that the managed settings named as the default `model` goes first in that list.